**Helping Claude cancel jobs and tell them apart**

When an agent on a model such as `claude-opus-5-6` runs slow jobs through async tools on the Claude Messages API, it needs a job's identifier before it can pass it to another tool, such as a cancel tool. The place to supply that identifier is the `content` of the call's running result, next to a statement that the work hasn't finished. If multiple jobs are active together, put the same identifier in every late result, the output sent afterward, which can help Claude attribute it correctly. A late result might look like this:

```json
{ "type": "tool_result", "tool_use_id": "toolu_01", "content": "Job job_42 finished: 1 test failed." }
```